# Decision guide: filling in the `skills` option in the Claude Agent SDK

The `skills` option on `query()` controls which skills Claude can invoke in the main conversation, in both the TypeScript and Python SDKs.

**Should Claude be able to use everything that was discovered?** Pass `skills: "all"` (`skills="all"` in Python). Do not reach for a wildcard. The list form accepts exact skill names only, and `query()` rejects the list before the session starts if an entry can't work as an exact name.

**Should Claude use only a few skills?** Pass a list, and choose the name form by where each skill comes from:

| Skill origin | Name to list |
|---|---|
| Your own skill | The skill's directory name |
| A plugin | `plugin:skill` |
| An added directory, with a name clash | The prefixed name |

The last row concerns directories passed through `additionalDirectories` (TypeScript) or `add_dirs` (Python). A skill there receives a prefixed name when its name collides with an enterprise, personal or project skill, or with one in a directory added earlier. If `../api` and then `../web` each contain `verify`, and no other `verify` exists, the names are `verify` and `web:verify`. This requires Claude Code v2.1.309 or later.

**Do you need an unlisted skill to be out of reach entirely?** The list alone does not do that. It hides unlisted skills from the model, and the Skill tool rejects them. Their files stay on disk, where the Read and Bash tools can reach them. The list also places no limit on subagents, nor on dispatch by name, which is running a skill by sending `/<name>` in a prompt.